**Who actually runs the tool when my Claude API agent "uses" one? I assumed Claude did it and would respect whatever permissions my app has.**

For the tools your application handles, the work is split in two. Claude emits a tool call, and your harness, meaning the code you write around the API, handles that call.

The second half of your assumption needs correcting. Claude has no knowledge of your application's security boundary, its approval policy, or the interface your users see. It can't tell that your app keeps a certain directory off limits or shows a confirmation dialog before deletions. Those rules belong to the harness, which has to enforce them when a call arrives. Design your tools so that the harness can recognize the actions those rules cover.